An admin who wants to lock a feature of the Claude for Office add-in for one person can do it through the bootstrap endpoint, the self-hosted service that the add-in calls at startup for per-user configuration. The response lists feature slugs in a JSON array, using the slugs that the manifest already accepts. Slugs locked for the whole organization must appear in that array too, because the per-user list takes the place of the manifest's list. The key is `disabled_features`, described in the claude-for-msft-365-install plugin of anthropics/financial-services:

```json
"disabled_features": ["skills.authoring"]
```